A wedding photographer has her booking agreement saved as a PDF. She would like the bride to sign first, the groom second, and the venue coordinator last. She has met only one of the three in person, so she also wonders whether the others can show who they are when they sign.

The RIA Sign plugin for Claude handles both wishes. It can send a PDF for signature to one or more signers, and the sender can set a signing order, which fixes the sequence in which people sign. It also offers optional identity checks consisting of a selfie and an ID photo. Because the checks are optional, the photographer decides whether to use them. Signers get the request on WhatsApp, and sending the PDF dispatches real WhatsApp messages to them.